**I left `permission_policy` off the agent toolset entirely, expecting everything to run unchecked. On Amazon Bedrock, my Claude Managed Agents calls aren't all going straight through. Why?**

The `always_allow` default you're expecting is the API default for the agent toolset, and Amazon Bedrock uses its own. There, an agent toolset or MCP toolset that a request sends with no permission policy gets `auto`. Where `auto` isn't available, it gets `always_ask` instead.

Either would explain what you see. Under `auto`, the server determines whether to allow a call, deny it, or ask you. Under `always_ask`, each call waits for your approval, which you give with a `user.tool_confirmation` event. Managed Agents permission policies on Amazon Bedrock are in beta for all models.